**`claude rc` and workspace trust in the home directory**

`claude rc` got a more informative workspace-trust error in Claude Code 2.1.214, released July 18, 2026. When the command was run in the home directory, the improved message stated that trust there is never saved. It also suggested a remedy, which was to run the command from a project directory instead of the home directory.